Every Monday, a marketing coordinator at a regional law firm wants to see whether the firm's pages have moved up or down in Bing's results. He would also like a tool to tell Bing about each new article as soon as it is published. He finds Bing Webmaster Tools - Automations.app, a plugin in the Claude marketplace, and wonders whether it handles both chores.

It handles neither. The listing states that the plugin "does not track rankings or submit URLs." Position monitoring and URL submission would have to happen somewhere else.

The plugin's work is analysis: it examines Bing search performance, diagnoses index and crawl issues, and prioritizes sitemap, backlink and content fixes. For its input, it works with authorized data or exports. The coordinator therefore needs to supply one of those two, either data he has authorized for use or an export, to get an analysis of the firm's site.